**Reference: Tool Names in the 8am MyCase Plugin**

8am MyCase is a plugin in the Claude marketplace that connects Claude to MyCase, 8am's legal practice management software. It lets users look up and update matters, contacts, tasks, time and billing while staying in their AI workspace. The plugin's listing names its tools, the individual operations that it offers to Claude. The tools below are among those listed, grouped here by name.

**Linking tools, plus lead conversion.** Six tools begin with `add_` and link clients, companies or staff to a record. A seventh tool, `convert_lead`, is also offered.

```
add_clients_to_case
add_clients_to_company
add_companies_to_case
add_staff_to_case
add_staff_to_event
add_staff_to_task
convert_lead
```

**Case-related creation tools.** Six tools begin with `create_case`. Besides the case itself, their names refer to a document, a note, a stage, a status update and a subfolder.

```
create_case
create_case_document
create_case_note
create_case_stage
create_case_status_update
create_case_subfolder
```

**Other creation tools.** Eleven more `create_` tools name calls, clients, companies, custom fields, documents, events and expenses.

```
create_call
create_client
create_client_note
create_company
create_company_note
create_custom_field
create_custom_field_options
create_document
create_document_version
create_event
create_expense
```

Some patterns cut across the groups. Notes have three separate tools, one each for cases, clients and companies. Documents appear in `create_case_document`, `create_document` and `create_document_version`. Staff can be linked to three kinds of record, namely a case, an event and a task, while clients can be linked to a case or a company.